**Q: New to the Claude API here. My conversations are getting very long. Can old messages be summarized, and do I have to trigger that myself?**

They can, through compaction, and you choose who triggers it. Threshold compaction is the automatic kind. Once a conversation reaches a token threshold, the Claude API summarizes the older context inside the request.

On-demand compaction is a Messages API feature that leaves the timing to you. When your application asks for it, Claude writes a summary, and that summary replaces the earlier messages of the conversation. Choose threshold compaction if conversation size should be the trigger, and on-demand compaction if your own code should decide when the summary is made.